An outside consulting engagement became unnecessary when the code update program it had been brought in for finished in 7 months instead of the planned 18. Anthropic's case study reports this outcome for an engineering team working with Claude and presents it as the larger-scale counterpart to a fast upgrade of a core transaction service. The team belonged to Satispay, the Italian payment network.